Which target models might answer without a block of reasoning just because of who generated it? Three Opus versions (Claude Opus 5, 5.5 and 5.6), two Sonnet versions (Claude Sonnet 5.5 and 5.6), Claude Haiku 5.5, and Claude Fable and Claude Mythos models. For requests to any of them, the Claude API is able to omit a replayed `thinking` block when it came from another account that is no longer in good standing. This is preserved thinking's account-standing rule, and it removes the block without failing the call.